**Memo to a new teammate: before adding rows to the Claude configuration table**

You asked why our latency table for the Claude API workload has more rows than "try a smaller model", and how a row earns its price.

Each row is a configuration: a model, an effort level and a thinking setting. We vary the three together because their effects can't be ranked in advance. A bigger model run at low effort may come out ahead of a smaller one at high effort on both axes, or it may lose on both, and the eval is how we find out. That is why the table includes current-generation models above the one we run as well as below it, each with only the effort levels and thinking settings that it accepts.

Before a new row is scheduled on the eval, send it roughly twenty requests spread across our task types. Record three things: whether the API accepted the configuration, the tokens used, and the seconds taken. Those figures price the row. Don't read anything else from the check, including quality. The baseline, our current setup, is priced differently, from its measured cost per request in the baseline run.

Fast mode rows are conditional. Add fast mode as a fourth axis if any of these holds:

- Our cost limit per task has room for it.
- The person we are measuring for has asked what it buys.
- It can be combined with savings, a smaller model for example, that might keep total cost per task inside the limit.

If none applies and no such combination looks promising, skip the runs. Enter it in the options table as "not tried: above your cost limit", with its price from the Fast Mode documentation.